**Test again**, a button on a connector's claude.ai test page, drives the returning-user check for sign-up from your connector (Signing in with Claude beta). It follows the new-user check, in which you click **Connect**, choose **Continue with Claude** in Claude's dialog box and complete the connection, expecting the same pages as on your test server. Next, log out of your product, return to the test page, click **Test again** and **Continue with Claude**, and finish connecting. You should reach the same account as before.